**Q: Is there a naming pattern to the Zoom Phone outbound calling operation IDs, or must I memorize all 24?**

A: One pattern covers them all. Replace `{Level}` below with `Account`, `Site`, `User` or `CommonArea`:

```
Get{Level}OutboundCallingCountriesAndRegions
Update{Level}OutboundCallingCountriesOrRegions
list{Level}OutboundCallingExceptionRule
Add{Level}OutboundCallingExceptionRule
delete{Level}OutboundCallingExceptionRule
Update{Level}OutboundCallingExceptionRule
```

Capitalization varies by verb. The list and delete IDs start in lowercase, as in `listSiteOutboundCallingExceptionRule`, while the Get, Add and Update IDs are capitalized, as in `AddUserOutboundCallingExceptionRule`. The Get ID ends in `CountriesAndRegions`, but its Update partner ends in `CountriesOrRegions`. These Zoom Phone API names appear in the endpoint inventory of the Zoom plugin in Anthropic's knowledge-work-plugins repository.